**Our browser runner moved to a machine with a much bigger display, and now the request that follows Claude's `screenshot` call is rejected. Same code as before. Why?**

The captures have probably outgrown the model's image size limits. With the Claude API's browser use tool (`browser_toolset_20260801`), your application runs the browser and returns each screenshot as an `image` block inside a `tool_result`. The API doesn't downscale toolset images. An oversized one makes the request fail with `invalid_request_error` before Claude runs.

Add a resize step to your executor, the code that carries out Claude's browser calls, so that every screenshot fits the limits of the model you're calling before it goes into the result. Leave room for the stricter per-image limit too, which takes effect once a request holds more than 20 images.